**Review exercise: predict the interpreter in a Claude Managed Agents cloud sandbox**

A cloud sandbox is the Anthropic-managed Linux container behind a `cloud` environment in Claude Managed Agents (beta). Several language versions sit side by side in it. Predict the outcome of each case, then check the answer.

**1. In a fresh shell the agent runs `python3`, `node` and `ruby`. Which versions start?**
The defaults start: Python 3.11, Node.js 22 and Ruby 3.3.

**2. The agent needs Python 3.12. Does it source a script?**
No. A non-default Python is called by its own command, here `python3.12`. Versions 3.10, 3.11, 3.12 and 3.13 are installed, along with pip, uv and Poetry.

**3. A script that imports pandas works under `python3`. Is pandas ready under `python3.12` too?**
It is not. The common libraries are installed for the default `python3` interpreter alone. That set includes NumPy, pandas and Matplotlib for data work, and openpyxl, python-docx, python-pptx and pypdf for documents.

**4. What does this line change?**

```bash
source use-node-24
```

It switches the current shell from Node.js 22 to Node.js 24. The Node.js package managers on hand are npm, Yarn, pnpm and Bun.

**5. A gem has to be tested on Ruby 3.1. What is the move?**
The agent sources the `use-ruby-*` script for that version, which is on `PATH`, and the current shell switches. Ruby 3.1, 3.2 and 3.3 are installed, with Bundler and RubyGems.

**6. Which languages switch the shell, and which one does not?**
Node.js and Ruby switch the current shell through a sourced script. Python picks its version through the command name.